**Q: A background hook is firing twice per event on our Claude Code self-hosted runner. It's in the host's `settings.json` and also in the project, but I thought duplicates were merged.**

Don't count on that from Claude Code 2.1.345 onward. That release, dated December 10, 2026, changed the self-hosted runner so that background hooks in the host's `settings.json` run even if a project lists the same hook. With the hook in both places, it can run twice, which fits what you're seeing. List the hook in one place only: remove it from either the host's `settings.json` or the project, and keep the other copy.